The Owner and Admin roles in a Claude organization carry no exemption from SCIM reconciliation. A user holding either role must be in an Identity Provider (IdP) group that is mapped to a role, or that user will be removed when SCIM group mappings are enabled. Group mappings assign roles and seat types from IdP group membership. Only the single Primary Owner is skipped by the sync. Among Claude plans, SCIM is available on Enterprise and not on Team.